Two instances of the same Zoom App can be running at once in the Zoom client. Opening the app during a meeting creates one of them, the meeting instance, whose running context is `inMeeting`. The other does not depend on that step, since it is always available: this is the main client instance, with the running context `inMainClient`. The partner-built Zoom plugin in Anthropic's knowledge-work-plugins repository documents this arrangement in its Zoom Apps SDK reference on running contexts.